**Q: Which Claude subscriptions come with API credit each month, and how much?**

Three plans include what Claude's pricing page calls monthly API credits, a feature that the page marks as new. Max includes $100/month, Ultra includes $200/month, and Team includes up to $500/month. The Team figure is a ceiling ("up to"), whereas the Max and Ultra figures are listed as plain amounts.

Free and Pro don't include monthly API credits. Neither do the two Enterprise plans, self-serve and sales-assisted. Monthly API credits are listed separately from usage credits, which are available on Pro, Max, Ultra and Team. A Pro subscriber has access to usage credits but receives no monthly API credits.